**Retriever**

`Retriever` is the coordinating Python class in the multi-index retrieval-augmented generation (RAG) pipeline from Claude Academy's Building with the Claude API course. It wraps several search indexes, such as `VectorIndex` for semantic search and `BM25Index` for lexical search. When a user query arrives, `Retriever` forwards it to every index that it wraps and collects what each one returns. It then merges the lists with reciprocal rank fusion, a technique that scores each text chunk from its rank in each list.